**Making a custom tool callable from Claude's code**

To have a supported model such as `claude-opus-5-6` call your database tool from a script, a Claude API request needs two declarations. One gives Claude a place to run code, with `code_execution_20260120` as the minimum version. The other defines your tool, including its output format, and marks code execution as its caller. Both go in the request's `tools` array, and together they enable programmatic tool calling. In Python:

```python
code_tool = {"type": "code_execution_20260120", "name": "code_execution"}
db_tool = {
    "name": "query_database",
    "description": "Execute a SQL query against the sales database. Returns a list of rows as JSON objects.",
    "input_schema": {
        "type": "object",
        "properties": {"sql": {"type": "string", "description": "SQL query to execute"}},
        "required": ["sql"],
    },
    "allowed_callers": ["code_execution_20260120"],
}
tools = [code_tool, db_tool]
```